**Delete External Storage (Claude API, beta)**

Delete External Storage is the Claude API's beta endpoint for deleting External Storage, a bucket registered from the organization's own cloud account.

```
DELETE /v1/organizations/external_storage/{external_storage_id}
```

Three kinds of storage are deleted at once: storage that is pending configuration, storage that is available, and storage that is active but was never attached. The exception is storage listed by an Enterprise Frontier Safeguards workspace policy. Other storage gets a 400 error that says what to do next.